**What streaming changes does Claude Opus 5.6 need for structured outputs? Our client drops a connection after 10 idle seconds.**

Ten seconds is too short. When you stream structured outputs or strict tool use on Claude Opus 5.6, the output comes in larger pieces, and as much as 30 seconds can pass between events. Raise the idle timeout so that it tolerates that gap.

The second change concerns incomplete tool calls. A call that never gets its `content_block_stop` event is unfinished, so discard it: don't execute it, and don't include it in what you send back to the API. A stream that contains such a call can finish with an `error` event, so your reader should be prepared for that ending.